**Q: I assumed the AI Runtime skill in the Databricks plugin for Claude was about serving models. Is it?**

No, it is about training. The `databricks-ai-runtime` skill covers Databricks AI Runtime, described as the `databricks air` CLI commands for submitting and managing GPU training workloads on Databricks serverless compute. Its description says to use it for writing and submitting `databricks air` workloads. Three details define its scope: the interface is the command line, the work is GPU training, and the compute is serverless. Model Serving does appear among the areas that the Databricks plugin covers overall, but the stated purpose of `databricks-ai-runtime` is training workloads.